**Bundle is on both our workspace and #support. If I remove it from #support, does that carve the channel out?**

*I figured a channel-level removal would act as an exclusion.*

No. In the Claude Tag API (beta, Claude Enterprise organizations only), each attachment of a Bundle, a named set of access for Claude in Slack, is a separate Bundle target. Detaching deletes one target and leaves the rest in place. A Bundle attached to a workspace also reaches that workspace's channels, so Claude would still have the access in #support through the workspace attachment.

Check where the Bundle is attached before you detach anything. That lookup reveals other attachments that reach the channel, and it gives you the `btgt_` target ID that the detach request needs alongside the Bundle's `capp_` ID.